A bookkeeping firm's IT generalist wants staff to stop running Claude coding sessions on remote machines altogether. His first idea was to delete the list of approved hosts, reasoning that no list means no access.

In Claude Desktop, that does the opposite. `sshHostAllowlist` controls which hosts SSH sessions in the Code tab may use, and when the key is unset it restricts nothing. An empty array is different: Desktop treats it as a list that no host matches.

```json
{
  "sshHostAllowlist": []
}
```

To turn SSH sessions off, he sets this empty array in every managed source, meaning server-managed settings as well as Claude Code's MDM policy or managed settings file on each computer. Covering all of them matters because there are moments, such as after launch and before the server fetch, when Desktop isn't holding users to both sources.